DeepL's plugin for Claude does more than translate between languages. According to its Claude marketplace listing, users can also control formality and tone, rephrase their writing, or correct it. All of these functions are available from chat, alongside the plugin's translation of text and entire documents across 100+ languages.